**Q: I keep seeing PaidSync in the Claude marketplace. What does it actually hook Claude up to?**

PaidSync is a plugin in the Claude marketplace, made by the developer of the same name, that connects Claude to your own advertising and analytics accounts. On the advertising side, its listing names Google Ads, Meta, LinkedIn, TikTok and Microsoft Advertising, along with other ad accounts. For measurement and related Google tools, it adds GA4, Tag Manager, Search Console and Merchant Center. These are your own accounts, reached through a PaidSync connector that comes with the plugin.